Party planners who shop at an event supplies store want to say "a birthday for twenty kids, under budget" and get a coordinated list. The store's assistant, built from the open-source Claude for commerce blueprint, handles only search so far. Last time the developer extended it by hand, she pasted in instructions but forgot to connect a tool and wrote no tests.

The blueprint's Claude Code plugin bundles those steps into one command:

```
/add-commerce-flow
```

It adds one flow to an existing agent by doing three things. It copies the flow's skill, which in the shopping agent loads on demand to cover an area such as planning toward a goal. It wires the tools which that skill calls. It also writes the flow's first eval cases, so the new behavior arrives with tests. A full suite with a runner and a CI replay gate comes from a different command, `/author-commerce-evals`.